The Gateway Admin API is an admin API for spend limits served by the Claude apps gateway, the self-hosted service between Claude Code and Claude on Google Cloud. Organizations use it to set and change caps programmatically, which includes scripting cap increases, for example through a ticketing workflow. It can also feed spend-limit status straight into a ticketing system.